The tips for the create-viz skill, part of the Data Analyst plugin in Anthropic's knowledge-work-plugins repository, describe ways to shape a `/create-viz` request. Specifying "presentation" produces larger fonts and higher contrast. A user can also request multiple charts at once, and the example wording given for this is "create a 2x2 grid of charts showing...".